A TypeScript developer at a logistics company is defining types for the browser action that fills in shipping forms. He first typed the entered value as text only, then noticed that parcel counts and yes-or-no boxes also pass through the same action.

That action is `form_input` in the Claude API's beta browser toolset, and its input has three fields. `target` is a `BetaBrowserRefTarget`, meaning an element reference obtained from a prior `read_page` or `find` result. `value` is a `BetaBrowserFormInputValue`, which can be a string, a number or a boolean. `tab_id` is optional and picks the tab, with the active tab as the default.

```json
{
  "target": { "type": "ref", "ref": "ref_7" },
  "value": 3
}
```

His type for `value` therefore needs all three alternatives, and `target` should accept only the reference form.